A corporate finance manager studying a furniture competitor sees one lump figure for what it costs to make and deliver goods, and she wants it in pieces she can forecast. The initiating-coverage skill, from the equity-research plugin in Anthropic's financial-services repository, sets out those pieces in Step 3 (Model Operating Expenses) of Task 2, Financial Modeling.

The first part of that step is cost of revenue, also called COGS (cost of goods sold). The skill has Claude break it into four components. Product costs cover materials and manufacturing. Shipping and logistics is the second component, service delivery costs are the third, and other direct costs make up the fourth. After the breakdown, the workflow links these costs to revenue. Research and development, sales and marketing, and general and administrative expenses are modeled separately, later in Step 3.